A podcast-editing app sends Claude progress notes on a long render. To keep the history tidy, the developer discards any reply from Claude that came back blank or was cut short. Soon a request is refused, although each note looks valid.

With async tools on the Claude Messages API, one call can receive several results, but a response from Claude has to sit between any two of them in `messages`. Otherwise the API returns the 400 error `each tool_use must have a single result`.

Two progress updates sent in a row can cause it. So can the tidying: leaving out a response that was empty, or that `max_tokens` cut off, puts two results for the same call next to each other. To start debugging, the developer finds that pair of results. The repair depends on whether the older one is the first running result, a progress update, or a final result.